**Q: Here's a worry of mine: someone renames one of our plugin marketplaces, it ends up with another marketplace's name, and it quietly takes over. Can Claude Desktop on 3P guard against that?**

It can, with the `expectedName` field in the marketplace's entry. Each marketplace declares a `name` in its `marketplace.json` catalog file. When the entry sets `expectedName`, Claude Desktop rejects the fetch unless that `name` matches exactly, so a renamed marketplace can't silently replace another.

```json
{
  "source": "github",
  "repo": "acme-corp/claude-plugins",
  "expectedName": "acme-internal"
}
```

This entry passes the check only while `marketplace.json` has `"name": "acme-internal"`. If you rename the marketplace on purpose, change `expectedName` to the new name too.